**A link can be forwarded, so the server verifies who opened it**

The person who opens a link is not necessarily the person it was created for: an attacker may obtain a URL and pass it to someone else. A Model Context Protocol (MCP) server therefore has a mandatory duty (MUST, version 2026-07-28) to establish the identity of whoever opens the link, and to do so before accepting information. The duty attaches to URL mode elicitation, in which a server sends users to an external address for sensitive interactions.